Mei is writing typed client code for a research lab and keeps seeing two similar type names for per-tool settings. She wants to know which one means what. In Anthropic's beta Managed Agents API, the two types serve different roles.

`BetaManagedAgentsAgentToolConfig` is the configuration for a specific agent tool. `BetaManagedAgentsAgentToolConfigParams` is a configuration override for a specific tool within a toolset, meaning a group of tools.

Both are unions, so a value takes the form of one of several per-tool types. Each union has eight members. The first includes `BetaManagedAgentsBashToolConfig`, `BetaManagedAgentsEditToolConfig`, `BetaManagedAgentsReadToolConfig` and five more. The second includes `BetaManagedAgentsBashToolConfigParams`, `BetaManagedAgentsEditToolConfigParams`, `BetaManagedAgentsReadToolConfigParams` and five more. When Mei wants to override the settings of the bash tool alone, the matching member is `BetaManagedAgentsBashToolConfigParams`.